**Found what looks like a bug in MCP Apps. Who do I tell?**

Two channels take feedback on MCP Apps, the interactive UI that an MCP server renders inside a Claude conversation. You can email mcp-apps@anthropic.com, or open an issue on the modelcontextprotocol/ext-apps repository on GitHub at https://github.com/modelcontextprotocol/ext-apps/issues. Either one works for reporting a problem, and either one works for suggesting a change. If the problem is that your tool runs but no app appears in Claude, the Troubleshoot MCP Apps page in the Claude docs lists what to check and covers fixes for an app that doesn't render.